Late activities in the Compliance API Activity Feed are those that become queryable after the feed's usual 1-minute indexing lag, with a `created_at` that is already in the past. Any Security posture activity (`org_security_control_attestation_updated`) can be late. An integration that only asks for newer activities, through a cursor or an advancing `created_at.gte`, never sees one. Reading the feed unfiltered does not help, because the gap comes from moving only forward in time and has nothing to do with `activity_types[]`.